**File downloads and 153.61.208.0/21**

File downloads performed by Anthropic services originate from one of two outbound ranges: `160.79.104.0/21` or `153.61.208.0/21`. Their second range sets them apart from traffic such as webhooks and connectors, which pairs `160.79.104.0/21` with `153.61.216.0/21` instead. Outbound here means that Anthropic makes the connection to your system, so a server hosting the files sees these downloads as incoming requests.